**Before the first request: what to settle on each cloud route to Claude**

Some choices that affect cost are best made ahead of launch. They differ by platform.

**Amazon Bedrock: choose an endpoint type.** For Claude Sonnet 4.5, Haiku 4.5, Opus 4.5 and later models, pick global when maximum availability is the goal, since global endpoints route dynamically. Pick regional when data must be guaranteed to travel through specific geographic regions, and budget 10 percent above the global price. Confirm whether your code calls `bedrock-mantle` or `bedrock-runtime`, because the implementation details depend on it.

**Claude Models on Google Cloud (Google managed): check the model against the endpoint.** Starting with Claude Sonnet 4.5, Haiku 4.5 and Opus 4.5, this platform offers global endpoints and multi-region endpoints, the latter routing dynamically within a geographic area. Regional endpoints are offered for Claude Sonnet 4.6 and earlier models. Multi-region and regional endpoints both cost 10 percent more than global ones.

**Claude Platform on AWS: get the private offer accepted.** Your Anthropic account representative supplies the terms of a private offer. When you sign up on the Claude Platform on AWS service page, the AWS Console searches for an offer associated with your account and asks you to accept it in AWS Marketplace. Any usage that predates acceptance cannot be discounted afterward.

**Holders of a Bedrock private offer: make one call first.** If you already have an Amazon Bedrock private offer and plan to adopt Claude Platform on AWS, contact your Anthropic or AWS account representative before you begin, to ensure that your discounts are applied correctly.